**Some Claude examples pass `system` as a string and others pass a list of dicts. Is one of those deprecated?**

The Anthropic Python SDK's `client.messages.create` accepts both forms for its top-level `system` argument, which holds the system prompt. The plain string is the shorter one:

```python
import anthropic

client = anthropic.Anthropic()
response = client.messages.create(
    model="claude-opus-5-6",
    max_tokens=16000,
    system="You are a helpful coding assistant. Always provide examples in Python.",
    messages=[{"role": "user", "content": "How do I read a JSON file?"}]
)
```

The list form is made of `{"type": "text", "text": ...}` blocks. Each block is a dictionary, so it has room for a `cache_control` marker for prompt caching. With the prompt text stored in `STABLE_SYSTEM`, the argument becomes:

```python
system=[{"type": "text", "text": STABLE_SYSTEM, "cache_control": {"type": "ephemeral"}}]
```